The ap-processor skill, one of the skills in Anthropic's Small Business plugin in the `anthropics/knowledge-work-plugins` GitHub repository, includes a reference file at `small-business/skills/ap-processor/reference/gotchas.md`. The file catalogs accounts-payable failure modes "that pay a bill twice, pay the wrong one, or quietly wreck the books." It holds eight gotchas. Each one explains why the mistake matters and then shows a bad example next to a good one.